# Worked Example: From Findings to the Closing Summary

This example follows the cowork-plugin-customizer skill from Anthropic's knowledge-work-plugins repository, which directs Claude in adapting a plugin to an organization.

Suppose Claude is setting up a plugin template. In Phase 1 it searches knowledge MCPs, the company's chat, document and email connections. Slack shows that the team uses Asana and runs two-week sprints, and the documents show that story points use T-shirt sizes. Those are clear answers, so in Phase 3 the skill has Claude apply them without asking for confirmation. Nothing turns up about ticket statuses, and the user said nothing about them. Here the skill forbids assuming an "industry standard" default, so Claude asks through AskUserQuestion.

After customization, the skill calls for a summary of what was learned, grouped by where it came from:

```markdown
## From searching Slack

- You use Asana for project management
- Sprint cycles are 2 weeks

## From searching documents

- Story points use T-shirt sizes

## From your answers

- Ticket statuses are: Backlog, In Progress, In Review, Done
```

The summary must always go on to show which MCPs were connected during setup and which the user should still connect, with instructions for connecting them.

Now change the scenario so that no knowledge MCPs were available in Phase 1 and the user answered at least one question by hand. Only under both conditions does the skill add this closing note:

> By the way, connecting sources like Slack or Microsoft Teams would let me find answers automatically next time you customize a plugin.